A contracting manager receives a seaside hotel's new agreement as a long PDF, full of tables with different prices for summer and winter, sea-view rooms, half board and single use. Retyping it all into the company's system would take him hours.

His company uses itinovo, a CRM for travel agencies, tour operators and DMCs, which the itinovo CRM plugin in the Claude marketplace lets users work on by talking to Claude. The plugin's load-supplier-price-list skill fits his case. According to the listing, it loads a supplier's price list or contract into itinovo as the supplier, with its rates by season, room, board and occupancy.

The document can be a PDF, a spreadsheet or a web page the user opened. The hotel's PDF qualifies, and its tables correspond to those four rate dimensions.